A tutoring app moved its self-hosted Claude Managed Agents server from the in-memory store to Postgres. Earlier, the developer had lowered `limits.max_active_sessions` to hold down simultaneous work during exam season. Since the move, far more turns run together than that number should allow.

The cap on concurrent turns is a different setting for each store. `limits.max_active_sessions` (`CMA_LIMITS__MAX_ACTIVE_SESSIONS`) applies only with `store.backend: memory`. It counts the sessions that run a turn at once, defaults to `64`, and treats `0` as no limit.

With `store.backend: postgres`, the setting to use is `scheduler.max_concurrent_turns` (`CMA_SCHEDULER__MAX_CONCURRENT_TURNS`), which applies to that store only. It is the most turns that one server runs at once, so it counts per server. Its default is `128` and its minimum is `1`, which means `0` isn't available as an unlimited value. The developer should set this key in the YAML settings file and restart.